"Mute Bot" is a complete example in the Zoom plugin's Windows Meeting SDK guide (anthropics/knowledge-work-plugins). The bot mutes itself on joining and automatically accepts unmute requests from the host. Its `SetupMuteBot()` function gets the audio controller and returns if that is null, registers a `MuteBotAudioListener`, joins VoIP, and mutes itself with `MuteAudio(0, true)`.

```cpp
void SetupMuteBot() {
    IMeetingAudioController* audioCtrl = meetingService->GetMeetingAudioController();
    if (!audioCtrl) return;
    audioCtrl->SetEvent(new MuteBotAudioListener(audioCtrl));
    audioCtrl->JoinVoip();
    audioCtrl->MuteAudio(0, true);
    std::cout << "[BOT] Mute bot active - will auto-accept host unmute requests" << std::endl;
}
```